`google_cloud` is an extra of Python's `anthropic` package, and `google-cloud` is a feature of Rust's `anthropic` crate. Each one adds the beta SDK client for Claude Models on Google Cloud (Anthropic managed).

Python, which gets `AnthropicGoogleCloud`:

```bash
pip install -U "anthropic[google_cloud]"
```

Rust, which gets `google_cloud::Client` and also installs `tokio`:

```bash
cargo add anthropic --features google-cloud
cargo add tokio --features macros,rt-multi-thread
```

The Python extra is spelled with an underscore, and the Rust feature with a hyphen.